`claude_plugin_security_scan_override_updated` is an activity type returned by the Claude Compliance API endpoint `GET /v1/compliance/activities`. It records one of two things: an administrator allowed a plugin version despite the verdict of its security scan, or that allowance was revoked. The `action` field tells the cases apart and takes `allowed`, `revoked` or `unspecified`.

```json
{
  "type": "claude_plugin_security_scan_override_updated",
  "action": "allowed"
}
```

Only two of the activity's fields are shown in this fragment.